# Lab exercise: fill in the worker

This exercise builds a Python worker for a Claude Managed Agents (beta) self-hosted sandbox. The worker serves an internal MCP server's tools, which are already declared on the agent as custom tools.

**Task 1.** Import the HTTP transport. Use `from mcp.client.streamable_http import streamable_http_client`. If the import fails, check your `mcp` version: the name arrived in 1.24, replacing `streamablehttp_client`.

**Task 2.** With `mcp_session` initialized and `client = AsyncAnthropic(auth_token=environment_key)` open, convert the server's tools and run the worker with them and the built-in toolset.

```python
from anthropic.lib.environments import EnvironmentWorker
from anthropic.lib.tools.agent_toolset import beta_agent_toolset_20260401
from anthropic.lib.tools.mcp import async_mcp_tool

listed = await mcp_session.list_tools()
mcp_tools = [async_mcp_tool(tool, mcp_session) for tool in listed.tools]
await EnvironmentWorker(
    client,
    environment_id=environment_id,
    environment_key=environment_key,
    workdir="/workspace",
    tools=lambda env: [*beta_agent_toolset_20260401(env), *mcp_tools],
).run()
```

Read `environment_key` from `ANTHROPIC_ENVIRONMENT_KEY` and `environment_id` from `ANTHROPIC_ENVIRONMENT_ID`. Create `/workspace` first, since the directory has to exist when the worker starts.

**Task 3.** Name the equivalents of the two helpers in other SDKs. *Answer:* TypeScript uses `mcpTools()` with `betaAgentToolset20260401()`, and Go uses `mcp.NewBetaTools()` with `agenttoolset.BetaAgentToolset20260401()`.

**Task 4.** Describe what happens when the model calls one of the wrapped tools. *Answer:* it is handled like any custom tool call. The agent emits an `agent.custom_tool_use` event, the worker forwards the call to the server over the MCP session it holds open, provided the call is allowed, and the server's response is posted as the `user.custom_tool_result`.